**The `between_tools` thinking type on Claude Opus 5.6**

In the Claude Messages API, `thinking: {"type": "between_tools"}` is the setting that turns off up-front thinking on Claude Sonnet 5.5. Claude Opus 5.6 (`claude-opus-5-6`) does not accept it and answers such a request with a 400 error. A request moved from Claude Sonnet 5.5 needs one of two edits: switch the type to `"adaptive"`, or drop the `thinking` field altogether. Adaptive thinking is on in both cases.

```json
{
  "model": "claude-opus-5-6",
  "max_tokens": 16000,
  "thinking": { "type": "adaptive" },
  "messages": [{ "role": "user", "content": "..." }]
}
```